**Q: I assume a pure legal-advice email with our in-house lawyer always passes unflagged in the claude-for-legal privilege-log-review skill?**

Not always. The skill, from Anthropic's litigation-legal plugin, lists four kinds of confidently privileged (✅, no flag) entries: client communications with outside counsel seeking or providing legal advice, with no third parties copied; client communications with in-house counsel that are clearly legal rather than business advice, with no third parties; work product created in anticipation of litigation, by or for counsel; and communications within the control group about legal strategy. Your email fits the second kind, but with a limit. When the jurisdiction is non-US or the matter touches EU regulators, there is no ✅ tier for in-house communications, and they are flagged for attorney review with a jurisdiction note.